**Comparison: Claude Fable 5 and Opus 4.8 in JetBrains's evaluations**

The figures below were reported by JetBrains CTO Vladislav Tankov in an interview published by Anthropic on August 13, 2026. They describe results in JetBrains's own evaluation suite and environment.

| Measure | Claude Fable 5 | Opus 4.8 |
|---|---|---|
| Python pass rate | 44.3%, the best in the suite | 28.2% |
| Head-to-head Python tasks solved by only one model | 18 | 2 |
| Steps to reach a solution | About 22% fewer | Baseline |
| Behavior on Java tasks | Worked with the code in front of it | Repeatedly tried to pull in outside resources |

Tankov described the pass-rate gap as a 16-point jump. On Java, he noted that the outside resources Opus 4.8 kept reaching for almost never help in JetBrains's environment, and that Claude Fable 5 skipped that step entirely. He read the lower step count as less trial and error on the way to working code.

One further result concerns reliability. Whenever its code ran, Claude Fable 5 passed JetBrains's tests far more often than either Opus model it was measured against. Tankov gave this weight because code that executes but returns wrong answers is, in his words, "the most expensive kind of failure to catch."

The numbers did not lead him to dismiss Opus. Speaking of Opus without naming a version, he called it a workhorse: "you can be very sure it will do the work." Claude Fable 5 is the choice when good reasoning is really needed, when the developer almost needs a partner and is unsure how to do the thing. His example was a rich text editor component that JetBrains had attempted a few times over the years; a tech lead tried again, and Claude Fable 5 "almost one-shotted it."